An agency lead, Marco, looks after projects spread over Node.js servers, a Bun script and a Cloudflare Worker. Before he standardizes on one library for calling Claude through Google Vertex AI, he checks that it runs everywhere his teams deploy.

The Anthropic SDK for Google Vertex (`@anthropic-ai/vertex-sdk`) supports TypeScript 4.5 or later, along with these runtimes:

- Node.js 18 LTS or later, limited to versions that have not reached end of life (non-EOL)
- Deno v1.28.0 or higher
- Bun 1.0 or later
- Cloudflare Workers
- Vercel Edge Runtime
- Jest 28 or greater with the `"node"` environment
- Nitro v2.6 or greater

All three of Marco's platforms appear on the list, provided that the Node.js servers run a non-EOL release from 18 LTS onward and Bun is at 1.0 or later. React Native and Jest's `"jsdom"` environment are not supported at this time.